**Troubleshooting a policy review: encryption and overwrite rules in an EFS bucket**

These entries cover points that can look inconsistent when reading the IAM policies in the CloudFormation template for a customer-held Amazon S3 bucket with Enterprise Frontier Safeguards (EFS) on Claude Platform. SSE-KMS means S3 server-side encryption with a KMS key, here the key that the stack creates.

**"One review write statement lacks the `If-None-Match` condition."** `If-None-Match` makes S3 refuse a write onto a name already in use. The template applies it by prefix:

| Prefix | Writing role | SSE-KMS with the stack's key | `If-None-Match` |
|---|---|---|---|
| `transcripts/` | transcripts | Required | Required |
| `review-summaries/` | review | Required | Required |
| `review-notices/` | review | Required | Required |
| `review-cases/` | review | Required | No condition |

The statement without it is `ReviewWritesCasesNamingTheKey`, which covers `review-cases/`.

**"Could a transcript be stored under a different key?"** Not through the transcripts role. Its write must send `s3:x-amz-server-side-encryption` as `aws:kms` and give the full ARN of the stack's key, so all transcripts end up encrypted under that key. Review role writes must name the same key.

**"Why does the verify role touch the key and the encryption settings?"** That role serves "Test setup" and later checks. It may call `kms:DescribeKey` on the bucket key and read the encryption configuration, along with location, versioning, lifecycle, public access block, ownership controls, Object Lock, replication, inventory settings and the bucket policy. Reading tags and the Intelligent-Tiering configuration, and listing `inventory/` reports, are also within its grants.